A team lead at a logistics firm has to brief two new engineers on Zoom's Windows meeting toolkit, and he wants to tell them where everything begins and how far down it goes.

The singleton hierarchy guide in the partner-built Zoom plugin (part of Anthropic's knowledge-work-plugins repository) describes the Zoom Windows Meeting SDK as a tree of singletons 4 levels deep. Level 0 is the set of global factory functions in `zoom_sdk.h`. They lead to five Level 1 services: `IAuthService`, `IMeetingService`, `ISettingService`, `INetworkConnectionHelper` and `ICustomizedUIMgr`. Of these, `INetworkConnectionHelper` is a leaf, meaning nothing hangs beneath it, and `ICustomizedUIMgr` is the one for Custom UI Mode.

His briefing can therefore be short: every interface in the tree is reached from `zoom_sdk.h` through one of those five services, and no path goes deeper than Level 4.